A tester named Aiko filed three bugs against her team's Claude Code sound theme: it went quiet while Claude waited for approval, quiet again while she dictated, and nearly quiet when she switched to her browser.

All three are expected behavior of theme sound in the Desktop app's Code tab (Claude Code v2.1.329 or later). A theme's `ambience` is its background sound, and its cues are short sounds for events. The app holds them back in these situations:

- While a permission prompt or a question waits, only `cues.ask` can play. Answering it brings the other sounds back.
- During dictation, a voice call, or a reply being read aloud, the ambience and every cue are silent until that speech ends.
- While the window lacks focus, `cues.done`, the sound for a finished turn, is the only one that can play. Clicking in the window restores the rest.